A head of discovery research at a mid-sized biotech has a backlog of published papers that her team cannot read fast enough, and her board wants to know how soon AI might shorten the search for new drug targets. Anthropic's Enterprise AI Transformation Guide for Life Sciences gives one picture of the answer. Its closing chapter, "The vision: AI-first enterprises that reshape life sciences," opens with the line "Six months from now, your organization could look different." In that envisioned organization, research teams compress discovery timelines by months. The mechanism Anthropic describes is AI agents doing two jobs: synthesizing decades of literature and surfacing novel targets. When she briefs the board, she should present this as Anthropic's vision of what could happen within six months, since the guide frames it as a possibility rather than a measured result.